To cut the amount of text on slides while still having the full wording to say aloud, move that wording somewhere the slide doesn't show it. In a deck made with Claude Slides, that place is the speaker notes. Ask Claude for notes written as a script you can read from, or type them by hand under each slide. Either way, nothing in the notes is displayed on the slide.